Delivery states in the Claude Console describe each OpenTelemetry destination, an OTLP endpoint that receives Claude API spans. **Healthy** means the last delivery succeeded, and **Failing** means it failed. **No data** means the API hasn't tried a delivery yet. **Disabled** means the destination doesn't receive spans. Hover over **Failing** for the error or over **Disabled** for the reason. The state appears in the **Delivery** column and can be up to a minute late.